A makefile target that captions photos for an animal shelter ends each `ant` command with `--workspace-id`. The team is switching to Claude Models on Google Cloud (Anthropic managed), the Claude API reached through a Google Cloud project, and plans to paste the new workspace ID after the same flag.

That flag has to go. The `ant` CLI sends its value, or the value of `ANTHROPIC_WORKSPACE_ID`, as an `anthropic-workspace-id` header, and it keeps doing so for this offering. Requests here must not carry that header, because the workspace ID is part of the URL:

```text
https://claude.googleapis.com/v1/projects/{project}/locations/global/workspaces/{workspace}/invoke
```

Leave both unset. Name the workspace with the `--google-cloud-workspace-id` flag, or with its environment variable:

```bash
unset ANTHROPIC_WORKSPACE_ID
export ANTHROPIC_GOOGLE_CLOUD_WORKSPACE_ID=your-workspace-id
```